**Q: On Google Cloud, do I pass my workspace as a header when I fetch a Managed Agents session? I can't work out where the project goes either.**

In the Google Cloud (Anthropic managed) form of the beta Get Session call, both the project and the workspace ID are part of the URL path, and the example sends no workspace header:

```bash
curl https://claude.googleapis.com/v1/projects/$ANTHROPIC_GOOGLE_CLOUD_PROJECT/locations/global/workspaces/$ANTHROPIC_GOOGLE_CLOUD_WORKSPACE_ID/invoke/v1/sessions/$SESSION_ID \
    -H 'anthropic-version: 2026-10-21' \
    -H 'anthropic-beta: managed-agents-2026-04-01' \
    -H "Authorization: Bearer $(gcloud auth application-default print-access-token)"
```

The path names the project, the `global` location and the workspace, then `invoke`, followed by the usual `/v1/sessions/$SESSION_ID`. Authentication is a bearer token printed by `gcloud auth application-default print-access-token`.